The comps-analysis skill, part of the market-researcher plugin in Anthropic's financial-services GitHub repository, has Claude record key definitions in the notes of a comparable company sheet. One is the EBITDA calculation method, for which the skill lists Gross Profit + D&A or Operating Income + D&A (D&A being depreciation and amortization). Another is the Free Cash Flow (FCF) formula, Operating CF - CapEx. The notes also explain special metrics such as Rule of 40 and FCF Conversion, and define time periods such as LTM (last twelve months) and CAGR (compound annual growth rate) calculation periods.